**`sessionRetentionHold` deprecation in Claude Desktop**

`sessionRetentionHold` is a Claude Desktop managed key that kept idle sessions from being deleted by retention periods. It was deprecated in v4.16336.0 (2026-11-03). That release and later ones ignore it from 12:00 PM PT on December 17, 2026, and retention periods then permanently delete the idle sessions it had kept. Users get no warning in the app. The key was also removed from the configuration reference and the policy templates, which means a device profile rebuilt from the new templates drops it; set longer retention periods before rebuilding.